Owen's Administrative Law professor is new, so no old finals exist. His friend Keisha has two from her own professor and hopes they will reveal tomorrow's essay question.

The exam-forecast skill in the law-student plugin of Anthropic's claude-for-legal repository states limits that touch both of them. Without prior exams from the professor it cannot forecast, so for Owen it falls back to "here's what the syllabus covers, study that."

Keisha meets two limits. The skill does not work reliably with only 1-2 past exams, and it tells Claude to flag such a set as a thin sample. It also does not predict specific questions, however many exams are shared. Its reason is that "Past exams show patterns; they don't show you tomorrow's prompt." She can use what recurs to weight her review time, with the thin-sample warning in mind.